Anthropic's Plugins API, which includes endpoints such as Download Plugin Version Archive for fetching a plugin version's `.zip` file, is available to Claude Enterprise organizations only. Claude Platform organizations, meaning those on the Claude Console, cannot use it. Organizations that have HIPAA readiness enabled are also excluded from the Plugins API.